AI Executive Edge is a C-suite GenAI (generative AI) training masterclass run by Quantium, the Australian AI and data analytics company. Its format is peer-to-peer: Quantium's leadership team holds in-person sessions for other CEOs and executives, with three hours of practical training in a session. Quantium also extended the program to its clients, training their leadership teams to use generative AI in their own roles, as executive Justin Spratt told Anthropic.